**How to stop your shell profile from corrupting Claude Code hook output**

Claude Code hooks are shell commands that run automatically at lifecycle events, and they run in non-interactive shells. Your shell profile can still get involved. Git Bash sources it, as do some configurations such as `BASH_ENV` pointing at `~/.bashrc`, and anything it prints reaches stdout before your hook's JSON. These steps confirm the problem and remove it.

1. **Start with debugging on.** Launch Claude Code with `claude --debug`. To have the log written to a path you already know, use `claude --debug-file /tmp/claude.log` and follow it from a second terminal with `tail -f /tmp/claude.log`. In a session that was started without that flag, run `/debug` to enable logging and find the log path.

2. **Trigger the hook.** Do whatever fires the hook's event.

3. **Search the debug log** for this text:

   ```text
   Hook output does not start with {
   ```

   A match means that something was printed ahead of the JSON, usually by an unconditional `echo` in the profile.

4. **Guard the profile's `echo` statements** so that they run only in interactive shells:

   ```bash
   # In ~/.zshrc or ~/.bashrc
   if [[ $- == *i* ]]; then
     echo "Shell ready"
   fi
   ```

The test relies on `$-`, the variable that holds the shell's flags, where `i` stands for interactive. A hook's shell is non-interactive, so the condition is false and the greeting is skipped, while your interactive shells still print it.